**Repeated names in a Claude for M365 bootstrap `skills` array**

A `skills` array, the list of admin-provisioned skills that a bootstrap endpoint returns to Claude for M365 (the Claude Office add-ins on third-party platform deployments), may contain the same skill name more than once. The add-in then keeps a single skill for that name. It takes the last entry carrying the name and places it where the first entry stood. If a name appears at positions 2 and 9, the entry at position 9 is the one kept, and it occupies position 2.